A fitness-app team applied its standard cost template to all of its Amazon S3 buckets, adding a rule that archives older objects. Afterward, the active bucket connected to its Claude workspace shows **Failed last check** in the Claude Console.

The template is enough to cause that. For a bucket used as customer-owned storage with Enterprise Frontier Safeguards (EFS, in beta), two kinds of change make it fail both **Test setup** and the check Anthropic runs once a day:

- adding a lifecycle rule that expires or archives objects
- turning on S3 Object Lock

There is one permitted way to alter the bucket's lifecycle rules, which is setting `ReviewExpiryDays`. The team's archive rule falls outside it and shouldn't be on this bucket. Its developers should exclude the EFS bucket from shared templates that add expiry or archive rules or enable Object Lock.